**Q: I pushed a fix to our plugin repo, but Claude Desktop on 3P devices still run the old version. Isn't a push enough?**

That depends on whether the git marketplace is pinned. A pin means the entry's `ref` holds a full commit SHA, which fixes exactly the version devices get. In that case, set `ref` to the new commit SHA and deploy the configuration after you push.

An unpinned git marketplace follows the branch or tag in `ref`, or the default branch when `ref` is left out. There, you publish an update by pushing the change to that branch or by moving the tag.